**Testing checklist for the Zoom plugin's sample Team Chat bot**

The testing checklist in the chatbot setup example of the partner-built Zoom plugin (Anthropic's knowledge-work-plugins repository) has four items for its sample Zoom Team Chat bot, whose slash command is `/mybot`. Typing `/mybot help` should show the help message. Typing `/mybot ping` should get the response "Pong! 🏓". Typing `/mybot demo` should show buttons. The last item is a click on one of those buttons, which should cause the bot to send a confirmation message.